**I'm writing the branch that picks between "email the user" and "put it back on the queue" after an OAuth refresh fails. Which field should drive that?**

Branch on the top-level `status` returned by `mcp_oauth_validate`, the diagnostic call for `mcp_oauth` vault credentials in Claude Managed Agents (beta). It separates permanent failures from temporary ones. `invalid` means the grant is gone or the OAuth server answered the refresh with a 4xx, so the end user has to re-authorize. `unknown` covers a 5xx, a 429 or a network failure, which call for waiting and retrying. `valid` means the token works and nothing needs doing. In Python:

```python
validation = client.beta.vaults.credentials.mcp_oauth_validate(
    credential.id,
    vault_id=vault.id,
)
if validation.status == "invalid":
    print("prompt the end user to re-authorize")
elif validation.status == "unknown":
    print("wait and retry")
```